Supermetrics designed the guardrails of its Claude connector, which lets marketers create and edit ad campaigns through conversation, up front rather than patching them in after testing. Campaigns are created in a paused state, not live. Customers can set approval levels per account, and an approval page lays out each change for stakeholders to approve or reject. Co-CEO Mikael Thuneberg stated the principle behind them: "The system should never take an action that could surprise the user."